A developer holding an input in an unusual format does not have to check its extension against a list of permitted types before giving it to an agent. In Claude Managed Agents, a beta feature, support extends to every kind of file mounted in the session sandbox. The familiar groups, namely code, data, documents, archives and binaries, illustrate that range without bounding it, so a format missing from those groups is not thereby unsupported.